**I see both skills and plugins under Customize in the Claude desktop app. What does a plugin give me that a skill doesn't?**

A plugin is a bundle. In the Claude apps, it packages several skills together with connectors, commands, and agents, so you add the whole set as one unit. A single skill is just one task-specific procedure that Claude loads when a request matches it.

Bundling affects how you manage things. Skills inside a plugin turn on and off with the plugin, you manage them from the plugin's page, and you can't remove a skill that's part of an installed plugin.